**Q: Is there a flag to flip my self-view in Zoom Apps camera mode? Any version requirement?**

There is: pass `cameraModeMirroring: true` to `zoomSdk.drawParticipant`. It mirrors the video for self-view, and it requires v5.13.5 or later, according to the camera mode guide in the Zoom plugin of Anthropic's knowledge-work-plugins repository. Camera mode is the Zoom Apps SDK Layers API mode that overlays content on the user's own camera feed. The guide's quick start sets the option on the call that draws the user's video as the background layer, with `myUUID` as the user's ID and `rtWidth` and `rtHeight` as the camera frame size:

```javascript
await zoomSdk.drawParticipant({
  participantUUID: myUUID,
  x: 0, y: 0,
  width: rtWidth, height: rtHeight,
  zIndex: 1,
  cameraModeMirroring: true
});
```